Forking the client library looks like the only option to a team behind a farm-equipment maintenance assistant. The Claude API returns a property that their installed version of the Anthropic Go SDK has no struct field for, and they plan to patch one in.

The value is already reachable. The `.JSON` metadata struct on an SDK response includes `ExtraFields`, a `map[string]respjson.Field` that collects the properties in the response JSON that the struct doesn't define. This makes it useful for API features that aren't in the SDK yet. The team looks up the property by its JSON key and calls `.Raw()` to get its raw JSON value:

```go
body := res.JSON.ExtraFields["my_unexpected_field"].Raw()
```

Here `res` is the response struct and `my_unexpected_field` stands for the real key.